**The `"disabled"` thinking type and where it works**

`"disabled"` switches thinking off for a Claude Messages API request and takes no other fields in the `thinking` object:

```json
"thinking": {"type": "disabled"}
```

Seven models accept it with no effort condition: Claude Sonnet 5, Opus 4.8, Opus 4.7, Opus 4.6, Sonnet 4.6, Opus 4.5 and Haiku 4.5. Claude Haiku 5.5 and Claude Opus 5 accept it only at `low`, `medium` or `high` effort and return a 400 error at `xhigh` or `max`. Effort, set at `output_config.effort`, controls how much work goes into the whole response.